Custom agent skills have their own place in the Claude API, separate from the Files API for uploaded files and from the beta Agents API for agent configurations. Creating these skills and managing them happens on the `/v1/skills` path, which takes two kinds of request:

```http
POST /v1/skills
GET /v1/skills
```

The name for this part of the Claude API is the Skills API.